**Q: I assumed the main session in `/math-proof:siege` tidies up proof.md and the ledger between steps. True?**

That's mistaken. In the math-proof plugin's siege skill, the orchestrating session never writes or edits proof.md, the ledger files, notes.md, summaries, query files or answer files, whether finished or partial. It writes only state.md, index.md, the problem copy, the fallback r3_verify.md and result-so-far.md. Those last two it produces by copying or concatenation alone. Beyond that, it copies or moves files only where a step says so, using cp or mv for summary.md and for the r3_verify.first renames in the proof tail, the stage that follows the rounds.